An internal training manager is curious what prompts a busy colleague to try a new AI tool for the first time. One documented case comes from Miro. Nicole Judson, its Influencer Marketing Manager, told Anthropic that she saw a LinkedIn post from a creator marketing leader who was using Claude Cowork to take a first pass on influencer scripts against a brief. "It clicked immediately," in her telling. The example matched her own bottleneck: she was managing nearly 90 influencers across three Miro events and spending a great deal of time on small errors that required no creative judgment. In Judson's case, then, the trigger for trying Claude Cowork was seeing someone in her own field apply it to a task she already had.